Hovering over a URL path in one developer's code-editor extension pops up a short note about that endpoint. Users have asked for the note to say whether an option exists for the provider to keep nothing from a call, and the entry for `/v1/messages` is still blank.

That path belongs to the Claude Messages API, which gives direct prompting access to Claude models. Requests to `/v1/messages` are eligible for zero data retention, abbreviated ZDR, and restrictions apply to the group that Anthropic calls Covered Models. An accurate hover note needs both halves: "ZDR: eligible (restrictions apply to Covered Models)."

With Anthropic's Python SDK, a Messages API request looks like this:

```python
import anthropic

message = anthropic.Anthropic().messages.create(
    model="claude-opus-5-6",
    max_tokens=1024,
    messages=[{"role": "user", "content": "Hello, Claude"}],
)
```

The extension can show the same note on calls of this shape.